**Q: The claude-quickstarts repo ignores `claude-lock.json`, so I take it that file should never go into version control. I'm building my own project from the Slack Managed Agents example. Leave it ignored?**

No, commit it. The README of the Slack × Claude Managed Agents quickstart advises committing `claude-lock.json` in a project of your own. The file is the lockfile that `ant apply` writes, and it records the IDs of the agent and environment that the bridge reads. The anthropics/claude-quickstarts repository ignores it for a reason specific to that repository: every reader creates their own resources. The ignore rule is not a general recommendation for projects that use the lockfile.